After an afternoon of edits, a startup founder sends his agent another message and sees the old behaviour. He changed three files in the NVIDIA OpenShell quickstart for Claude Managed Agents (`anthropics/claude-quickstarts`), and each one takes effect in a different way.

The agent definition, `agents/openshell-demo.md`, is applied with a command that publishes a new agent version:

```sh
ant apply --yes .
```

The sandbox rules in `policy.yaml` need a new session. `on-work.sh`, the script that runs for each claimed work item, reads that file each time it creates a sandbox, so an existing sandbox keeps the policy it has.

The `Dockerfile` takes two steps: restart `./start.sh`, which rebuilds the image, and then create a new session. Messaging the old session, as he did, picks up neither the policy edit nor the new image.